**Q: My service routes across several Claude models. Do I need a different threshold per model for switching from the 5-minute to the 1-hour prompt cache?**

For the three models measured, the thresholds sit close together. In Anthropic's 20-issue triage job, the break-even share of paused turns was about 3.3% on Claude Sonnet 5, 3.1% to 3.2% on Claude Opus 5.5, and about 3.1% on Claude Sonnet 5.5. Roughly 3% covers all three.

Individual sessions vary, though. Each figure is a median across sessions, computed from the context size at every turn. Where the pauses land matters: with 5% of turns paused, above the nominal break-even, the two durations still tied on Claude Sonnet 5 because those pauses fell on small prefixes.